**From a Python dict to something Claude can read as tool output**

After a calendar function finishes, a Python application may be holding a dict such as `{"event_id": "evt_123", "status": "created"}`. Anthropic's tutorial on tool-using agents gets it to Claude in three layers. The dict is first turned into a JSON string by `json.dumps(result)`. That string is then set as the `content` of a block, and the block is placed in the `content` array of a message with `"role": "user"`. The block type that the Claude Messages API uses for this purpose is `tool_result`.

```python
{"role": "user", "content": [
    {"type": "tool_result", "tool_use_id": tool_use.id, "content": json.dumps(result)}
]}
```